**The Zoom Plugin's Token + Scope Playbook**

Anthropic's knowledge-work-plugins repository on GitHub includes a partner-built Zoom plugin, a Claude plugin for planning, building and debugging Zoom integrations. Inside its rest-api skill sits a troubleshooting file titled "Token + Scope Playbook (Invalid Access Token / Missing Scopes)". The playbook addresses what it describes as the most common Zoom REST API forum failures. These are responses with status `401` or `403`, and errors containing the text "Invalid access token", "does not contain scopes" or "Access token is expired".

The playbook works through such failures in five steps. The first identifies the OAuth app type. The second verifies the rules for the `me` keyword, which appears in paths such as `users/me/...`. The third confirms that the scopes match the endpoint being called. The fourth checks token expiry and refresh, and the fifth confirms which account and app the token belongs to.

App type is the subject of the first step, and the playbook attaches a strong claim to it. A Zoom app may use Server-to-Server OAuth or User OAuth, and the playbook names the wrong app type as the number one cause of the complaint that a token "works for endpoint A but not endpoint B". The answer to the first step also carries into later ones, since the playbook's rules for the `me` keyword and its advice on expiry are each given separately for the two app types.